Weeks after her dog-walking marketplace's connector was listed, the developer still sees every newcomer in Claude land on her ordinary registration form. She finished the server changes for quicker sign-up and expected Claude to start offering it without further action.

Sign-up from your connector does not switch on by itself. The feature is a dialog box in Claude that offers **Continue with Claude** to people who add a connector, and it stays off for a listing until the developer asks Anthropic to turn it on. Anthropic reviews the connector first, so she requests that review from her OAuth app's **Settings** tab in the Claude Console.

The feature belongs to Signing in with Claude, a Beta Service. It is prerelease software whose endpoints, parameters and behavior can change during the beta, and it might not be suitable for production use.